**Your tracker still shows runs as open after the session is gone**

A progress tracker fed by the event stream won't see workflow runs (executions of agent-written workflows) close when their Claude Managed Agents (beta) session is removed mid-run. What you can recover depends on the operation that succeeded. If the session was deleted, there is no `workflow_run` event for the endings. If it was archived, every open run ended as `{"type": "stopped"}`, and the closing events are available in the session's event list. Look there for `workflow_run.phase_ended` on unfinished phases and for each run's `workflow_run.status_ended`.